# Troubleshooting: a tool's sign-in doesn't reach the host through the self-hosted Agent Proxy

**Symptom.** A program in a Claude Code session sends its own sign-in in the `Authorization` header, such as a `.netrc` entry or a command-line tool's token. The destination behaves as if the sign-in never arrived.

**Expected behavior.** The self-hosted Agent Proxy forwards a session's own `Authorization` header to the request's own host and nowhere else. If the host is an allowed HTTPS host and the proxy adds no saved credential for it, the sign-in is forwarded.

**Causes to rule out**

1. *The URL uses plain HTTP.* The proxy removes `Authorization` on plain HTTP requests.
2. *The host is an Anthropic site.* The header is removed for `anthropic.com`, `claude.ai`, `claude.com`, and their subdomains other than `api.anthropic.com`.
3. *The host is GitHub's.* Removal applies to github.com, its subdomains, and the hosts GitHub uses for user content and for its container registry.
4. *The proxy adds a saved credential to the request.* By default, it then removes the session's header.
5. *`Authorization` is stripped.* When you configure the proxy to strip this header, it is removed from every request the proxy decrypts. A saved credential that sets `Authorization` is still added. This setup also requires runners to register directly.

**Sessions with Anthropic-managed git.** On runners started with `--use-anthropic-git-proxy` or `CLAUDE_RUNNER_USE_GIT_PROXY=1`, the proxy relays GitHub traffic to Anthropic, which makes each request with the git access that claude.ai set up for the session. The proxy drops `Authorization`, `Proxy-Authorization`, and your stripped headers from relayed requests, so a token that a tool sends to GitHub in `Authorization` isn't used. A token that a tool places in the query string or body of a relayed request reaches Anthropic.